A team comparing two Claude API prompts may want more than a winner: it may want the reason one prompt loses. Eval cases that bundle several skills obstruct that, because a retrieval miss, a reasoning slip and a formatting error each produce the same 0. If only an overall score is needed, bundled cases are acceptable. If the aim is explaining the difference, each case should exercise a single skill, which Claude Platform's eval health checklist calls "one capability per case."